A warehouse assistant needs live stock counts. Its developer currently asks Claude to print lines like "LOOKUP sku" and catches them with a regular expression, and some lookups are slow report jobs.

Tool use on the Claude API replaces that arrangement. It has three parts to learn: the schema for defining a tool, the `tool_choice` options, and the handling of tool results. The stock lookup becomes a defined tool whose results his code handles. The starting page is:

```
https://platform.claude.com/docs/en/agents-and-tools/tool-use/overview.md
```

For the slow jobs, he should look at async tools, which Claude Platform also supports for asynchronous tool calls. They have their own pages in the same folder, covering how to make calls async, the async tool loop, safe handling of async output, managing calls, use with other features, and errors.